**We have no chat window, so streaming refusals aren't our problem, correct?**

Our service is a backend worker built on Claude. Nobody watches the tokens go by.

**Answer:** Visible text is just one of four situations. A streaming refusal, where a safety classifier stops a Claude response before it finishes, matters to any app that:

- displays text to users as it arrives,
- acts on partial output, such as a tool call, before the response has ended,
- carries a conversation forward after a stream stopped early, or
- follows the events of a Managed Agents session.

A headless worker can easily match one of the last three. If yours runs tools mid-stream, resends its history or consumes Managed Agents events, it needs to check for refusals.